**Can Claude actually read text out of a picture or a PDF?**

*I have a pile of scanned pages and screenshots. Is Claude only for text I paste in, or can it pull the words out of files like these?*

It can work from the files. Claude's vision capability lets it read unstructured text and information inside images and PDFs and return it as structured text. The Claude Cookbook recipe "How to transcribe documents with Claude", published March 3, 2024, demonstrates this with the Anthropic Python SDK and the model `claude-opus-5-5`. Its worked examples use image files: a typed screenshot, handwritten notes, a filled-in form, a page to ask questions about, and an org chart converted to JSON.